# How to return a bare array from an MCP tool

Many production APIs answer with a top-level array. The GitHub Events API returns arrays of event objects, the AccuWeather Search API returns arrays of location matches, and a REST collection endpoint such as `GET /users` returns `[{...}, {...}]`. Forced wrapper objects made such APIs awkward to integrate with the Model Context Protocol (MCP). Proposal SEP-2106 (created 2026-01-06, Final) lets a tool return the array itself. Its `list_users` tool shows the steps.

**Step 1: declare the schemas.** The `inputSchema`, which describes the arguments, stays an object. The `outputSchema`, which describes the result, becomes an array.

```json
{
  "name": "list_users",
  "description": "List all users in the system",
  "inputSchema": {
    "type": "object",
    "properties": {
      "limit": { "type": "integer", "minimum": 1, "maximum": 100 }
    }
  },
  "outputSchema": {
    "type": "array",
    "items": {
      "type": "object",
      "properties": {
        "id": { "type": "string" },
        "name": { "type": "string" },
        "email": { "type": "string", "format": "email" }
      },
      "required": ["id", "name"]
    }
  }
}
```

**Step 2: put the array directly in `structuredContent`,** next to a `content` array that holds a text block.

```json
{
  "content": [
    {
      "type": "text",
      "text": "Found 2 users: Alice (u1, alice@example.com) and Bob (u2, bob@example.com)."
    }
  ],
  "structuredContent": [
    { "id": "u1", "name": "Alice", "email": "alice@example.com" },
    { "id": "u2", "name": "Bob", "email": "bob@example.com" }
  ]
}
```

**Step 3: support older clients.** Objects, arrays and primitives such as `42` or `null` are all valid in `structuredContent` when they conform to `outputSchema`, but pre-SEP clients may reject anything except an object. A server that sends an array or a primitive MUST therefore also emit a `TextContent` block containing the serialized JSON. The text block above is a readable summary, so include the serialized array as text too.